**One turn, several turn spans**

*My metrics treat each OpenTelemetry turn span as one agent turn. In Claude Managed Agents (beta) with async tools, I'm counting more turn spans than turns. Why?*

A turn span doesn't map one-to-one to a turn. It covers one period of the `running` status. When a turn goes idle at `requires_action`, that period is over, and the turn has more than one turn span.

For example, a turn that runs, goes idle at `requires_action`, and then runs again to its end has two periods of `running`, and therefore two turn spans. Counting these spans gives you periods of `running`, which overstates the number of turns whenever a turn goes idle that way. A single span's duration likewise describes only that period of the turn.